**Q: Zoom Meeting SDK for Web is throwing this in my console. What's wrong?**

```
CompileError: WebAssembly.instantiate(): Refused to compile...
```

This is a Content Security Policy (CSP) error, and the fix belongs in your policy's `script-src` directive. Add `'unsafe-eval'` to it, or add `'wasm-unsafe-eval'` if the browser supports that value. The browser support reference in the partner-built Zoom plugin for Claude, in the anthropics/knowledge-work-plugins repository, gives both options, and its sample policy already includes the first:

```
script-src 'self' 'unsafe-inline' 'unsafe-eval' https://zoom.us *.zoom.us dmogdx0jrul3u.cloudfront.net blob:;
```